**Five mistaken beliefs about message threads**

Message threads (beta, Claude Messages API, header `message-threads-2026-08-12`) let a client send only new messages while the server briefly retains the earlier conversation. Each belief below is false.

**"They are the threads from Managed Agents."** Session threads in Claude Managed Agents are a different feature from message threads.

**"A thread lasts an hour."** Plan for expiry 5 minutes after the last response that the API stored, and be ready for an earlier end. The API picks the retention time whenever it stores a response, and you can't set it. A longer time is possible, up to 1 hour, and it might change from one response to the next, so don't count on it.

**"A successful response means the turn was saved."** No create or continue response says whether the API stored the turn. Only the next continue request reveals it. The application is the source of truth: it keeps every message, and from the start it can replay, meaning resend the full conversation in a new create request.

**"Threading turns on prompt caching."** Caching is requested separately. The optional top-level `cache_control`, such as `{"type": "ephemeral"}`, asks for it on each turn. Without that field, later turns still carry only new messages, but nothing is cached unless you add cache breakpoints yourself.

**"In-memory storage makes threads ZDR eligible."** Message threads are not eligible for zero data retention (ZDR), even though thread contents (conversation, system prompt, tools) stay in memory, encrypted under a server-managed key, and never reach durable storage. Deletion happens no more than 1 hour after last use. Other ZDR-eligible features are unaffected by using threads.